**Does the batch discount on Claude Opus 4.5 cover generated tokens too, or just my prompts?**

It covers both. Batch API requests are billed at 50% off, and for Claude Opus 4.5 that discount applies to input and output alike.

The base prices are $5 per million tokens (MTok) for input and $25 per MTok for output, so halving them gives $2.50 and $12.50. Suppose a job consumes 10 million input tokens and generates 2 million output tokens. At base prices that is $50 plus $50, or $100. Through the Batch API the same job comes to $50. Claude Opus 4.5 is deprecated and retires on January 22, 2027, so these figures are only useful until then.